**Q: What shapes can `tool` take in a `tool_addition` entry of a Claude API compaction block?**

There are four. In the Claude API's Messages API under the compact-2026-09-04 beta, a `compaction` block summarizes a range of messages, and each `tool_addition` entry in its `tool_changes` array reports a tool that this compacted range made available. The entry's `tool` field is one of these types:

- `tool_reference` refers to a single tool by name.
- `mcp_tool_reference` refers to a single MCP tool.
- `mcp_toolset_reference` refers to every tool in an MCP server's toolset.
- `tool_definition` carries, by value, the definition in effect at the end of the range.

```json
{
  "type": "tool_addition",
  "tool": {"type": "mcp_toolset_reference", "server_name": "tracker"}
}
```

Whichever shape it has, send the entry back unchanged.